**When Claude gets an error instead of a tool result**

Suppose Claude calls a slow tool on an MCP server from Claude Code, and what comes back is an error message with no result. One cause is that the tool stayed silent for longer than Claude Code was willing to wait. Claude Code behaves like a person watching a large download, who keeps waiting while the progress bar moves and cancels when it stops for several minutes. A call to an MCP tool that ends this way has timed out.